`stopSequences` is documented as a list, yet its builder method in the Anthropic Java SDK also takes a `JsonValue`, as in this purely illustrative call:

```java
.stopSequences(JsonValue.from("STOP"))
```

The same technique applies to documented JSON body parameters and properties of the Claude API in general, whenever the value is undocumented or not supported by the SDK. On a Messages request it fails for `model`, `maxTokens` and a non-null `thinking` value. The SDK reads those three before sending, so `create()` and `createStreaming()` throw an `AnthropicInvalidDataException`.